Three paths are open to a research agent whose request for a summary came back empty: send it again with more room, send it again covering fewer messages, or go on with no summary at all. On the Claude API this situation arises with on-demand compaction, the beta `compact-2026-09-04`, whenever a 200 response lacks a `compaction` block. The field that guides the choice between the two retries is the response's `stop_reason`, which comes from the summarization call.